**Resumable Messages: stops with no token**

Resumable Messages, a Claude API beta, return a resumption token when the API can pause a turn so that a later request finishes it. Requests differ in how many pause points they have. Some, such as requests with a strict tool or an output format, pause at fewer points. A response to such a request can stop without a token, so enabling the feature doesn't guarantee that each stop is resumable.